The object that `client.beta.messages.toolRunner()` returns in the Claude TypeScript SDK (beta) supports exactly one iteration. After a `for await` loop has consumed it, it cannot be looped over again, so code that retries must hold it in a `let` variable and swap in a replacement. The replacement takes `runner.params`, which contains the conversation so far. Finished tool calls are part of that history and do not run twice, and the failed turn was never appended, so it is requested again.

```typescript
let runner = client.beta.messages.toolRunner({
  model: "claude-opus-5-6",
  max_tokens: 64000,
  tools: [getWeather],
  messages: [{ role: "user", content: "Is it raining in Oslo?" }],
  stream: true,
});

// after a failed turn:
runner = client.beta.messages.toolRunner({ ...runner.params });
```